**I've used Claude Code for a while and still mix these up: when should I reach for `/btw`, a subagent, or a fork?**

The three differ in what they start from and whether they have tools.

- **`/btw`** asks a side question. It sees your full conversation, or the subagent transcript you have open, but it has no tools.
- **A subagent** has tools, and it starts from the prompt it receives.
- **A fork** begins with a copy of the current conversation.

If Claude already knows the answer from this session, such as the name of a config file it read earlier, use `/btw`. If the answer requires going out and finding something new, use a subagent.